# How to keep the Claude Code advisor after January 2027

The advisor is a deprecated Claude Code tool that lets Claude consult a second, typically stronger model during a task. It is scheduled to turn off, and an environment variable keeps it available afterward.

**1. Find your date.**

| How you use Claude Code | Advisor turns off |
| - | - |
| Claude subscription or Anthropic Console account | January 5, 2027 UTC |
| Enterprise organization billed through AWS Marketplace | January 20, 2027 UTC |
| Claude Platform on AWS | January 20, 2027 UTC, with Claude Code v2.1.353 or later |
| Claude Models on Google Cloud (Anthropic managed) | January 20, 2027 UTC, with Claude Code v2.1.353 or later |

On the last two platforms, anyone running a version earlier than v2.1.353 has to turn the advisor off themselves in order to stop using it.

**2. Check your version.** The variable in the next step needs Claude Code v2.1.353 or later.

**3. Set the variable and restart.** Give `CLAUDE_CODE_ENABLE_DEPRECATED_ADVISOR` the value `1`:

```bash
export CLAUDE_CODE_ENABLE_DEPRECATED_ADVISOR=1
```

Restart Claude Code once the variable is in place.

**4. Handle cloud sessions separately.** For a cloud session, add the same variable to your cloud environment's variables and then start a new session. If the environment is a shared one, ask an Owner of your organization to add it.

Anthropic's recommendation is to choose a single strong model with `/model` instead, and the advisor's behavior, pricing, and availability may change.